Every time the developer of a sales assistant connects the agent to another external tool server, he also edits the network list by hand and copies in that server's hostname. He would like the servers already set up on the agent to be reachable without the second step.

Claude Managed Agents (beta) has a switch for this in cloud environments, which configure the agent's sandbox. Under `limited` networking, `allow_mcp_servers` defaults to `false`. Set to `true`, it allows outbound access to the MCP server endpoints configured on the agent, on top of whatever hosts `allowed_hosts` lists. In the Python SDK:

```python
environment = client.beta.environments.create(
    name="sales-assistant",
    config={
        "type": "cloud",
        "networking": {
            "type": "limited",
            "allowed_hosts": ["api.example.com"],
            "allow_mcp_servers": True,
        },
    },
)
```

This sandbox can reach `api.example.com` plus the agent's configured MCP endpoints.